Single-invoice lookups succeed all week at an accounting firm. Then someone asks the agent for a client's entire general ledger, and the agent answers that the ledger tool gave it an error. The developer calls the same tool by hand and gets valid data back.

The firm runs self-hosted Claude Managed Agents, and the ledger tool comes from a Model Context Protocol (MCP) server, which gives agents tools for other systems. Response size is one suspect worth measuring. A self-hosted server refuses any MCP response over 8 MiB, and the model is handed an error where the tool's result would have been.

The developer checks how many bytes the full-ledger call returns. If the count exceeds 8 MiB, the tool should send back less, such as one quarter at a time. Smaller responses pass, though long ones are still shortened, so the model might read just part of them.